**Review comments on a draft rollout plan for the new unified Claude experience**

The draft below was written for an Enterprise organization about to turn on Chat and Cowork unified, the admin setting for the experience that merges chat and Cowork. Each line is followed by the reviewer's comment.

> Create a second SSO application for the unified experience.

Remove this. There is no separate sign-in. Members authenticate to Claude as members of the organization, and SSO (SAML/OIDC), SCIM provisioning, and tenant restrictions carry over as they stand.

> Request new access keys for the Compliance, Analytics, and Admin APIs.

Not needed. All three work with existing access keys. The Compliance API covers unified conversations, and the Analytics API covers their analytics.

> Buy an MDM tool so that we can manage desktop extensions.

A device management (MDM) tool isn't required for that. On the Enterprise plan, owners can use Organization settings to control the Claude desktop app's extensions, auto-updates, workspace folders, and local MCP servers, and to block other accounts.

> Turn off Scheduled tasks to pause one team's weekly report.

Too broad. That switch in Organization settings applies to the organization: with it off, scheduled tasks that execute remotely are disabled, and users can't create new ones in the cloud.

> Old memory stays available indefinitely after the move.

Incorrect. Memory moves to a new memory system, and the old copy may be deleted 14 days afterward, or earlier if it has passed the data retention period.